To keep every option open, the developer of a brewery production planner marked all tools as usable both from Claude's scripts and by ordinary calls. A reviewer asks whether that is wise.

The setting in question is `allowed_callers`, part of programmatic tool calling on the Claude API. The feature lets supported models such as `claude-opus-5-6` call tools from code and requires the code execution tool at version `code_execution_20260120` or later. Listing both callers, `["direct", "code_execution_20260120"]`, is valid, but Anthropic recommends picking one per tool, since a single value gives Claude clearer guidance on how best to use it.

For the brewery, a tool that reads fermentation measurements across many tanks suits filtering in code:

```json
"allowed_callers": ["code_execution_20260120"]
```

A tool that schedules one bottling run can be called the traditional way:

```json
"allowed_callers": ["direct"]
```